**`keep-coding-instructions` in a Claude Code output style**

A custom output style in Claude Code, a file that injects instructions into the system prompt, replaces the default output style unless its frontmatter sets this option:

```
keep-coding-instructions: true
```

Without it, Claude Code loses the default instructions telling Claude it is helping with software engineering, including how to scope changes, when to add or omit code comments, what to do about security concerns, and verification habits like running tests before declaring work complete. Anthropic's June 18, 2026 article "Steering Claude Code" says the result is more of a general assistant than a software engineer assistant.